**Troubleshooting: no `update` on Claude Tag bundle targets**

**Symptom.** In the Anthropic TypeScript SDK, you look for `update` on the beta namespace `client.beta.organization.claudeTag.bundles.targets` and cannot find it.

**Cause.** The method does not exist. Targets, one of the collections nested under a Claude Tag bundle, come with `create`, `retrieve`, `list` and `delete` only. The confusion often starts with the neighbouring `bundles.domains` namespace, where `client.beta.organization.claudeTag.bundles.domains.update(domainID, { ...params })` changes an existing domain through POST /v1/organizations/claude_tag/bundles/{bundle_id}/domains/{domain_id} and returns a `BetaClaudeTagBundleDomain`. Targets have no counterpart to that call.

**What you can do.** Of the four target methods, two change a bundle's set of targets:

- `delete` removes one target. It takes `targetID`, sends DELETE /v1/organizations/claude_tag/bundles/{bundle_id}/targets/{target_id}, and resolves to a `BetaClaudeTagDeletedBundleTarget`.
- `create` adds a target. It takes `bundleID`, sends POST /v1/organizations/claude_tag/bundles/{bundle_id}/targets, and resolves to a `BetaClaudeTagBundleTarget`.

To check the outcome, call `list` with `bundleID`. It performs GET /v1/organizations/claude_tag/bundles/{bundle_id}/targets and returns a `BetaClaudeTagBundleTargetsPageCursor`.

In the code below, `params` stands for the parameters of each call.

```ts
// Remove one target
await client.beta.organization.claudeTag.bundles.targets.delete(targetID, { ...params });

// Add a target to the bundle
await client.beta.organization.claudeTag.bundles.targets.create(bundleID, { ...params });

// List the bundle's targets
const targets = await client.beta.organization.claudeTag.bundles.targets.list(bundleID, { ...params });
```